Picking a later date range does not guarantee a full count of Cowork sessions per connector. Many sessions that run in the cloud, in Anthropic-managed environments rather than on a user's machine, can be left out of that number whichever day is queried, including days after December 14, 2026. The Claude Enterprise Analytics API returns the number in connector usage as `distinct_session_connector_used_count`, and the shortfall applies under `cowork_metrics` and under `chat_cowork_unified_metrics.sessions`.